# Backfilling a quarter of daily Claude cost in Python

Suppose a Claude Console organization wants July through September 2026 as daily cost lines, formerly produced with `group_by[]=description` on the legacy `/v1/organizations/cost_report` endpoint. The beta Usage and Cost Analytics API needs three adjustments.

First, the quarter must be split. A request covers at most 31 days (24 hours with `1m` buckets), `ending_at` is required when `time_bucket_width` is present, and `starting_at` must be no earlier than January 1, 2026, and within the last 456 days. The legacy API had no such range limits.

Second, `description` is gone. Seven structured dimensions replace it, and they fit in a single request.

```python
from collections import defaultdict

client = anthropic.Anthropic()
months = [
    ("2026-07-01T00:00:00Z", "2026-08-01T00:00:00Z"),
    ("2026-08-01T00:00:00Z", "2026-09-01T00:00:00Z"),
    ("2026-09-01T00:00:00Z", "2026-10-01T00:00:00Z"),
]
by_day = defaultdict(list)

for start, end in months:
    rows = client.beta.organization.analytics.cost.list(
        starting_at=start,
        ending_at=end,
        time_bucket_width="1d",
        group_by=["model", "cost_type", "token_type", "context_window",
                  "service_tier", "inference_geo", "speed"],
        limit=1000,
    )
    for row in rows:
        by_day[row.starting_at].append(row)
```

The Python SDK sends the beta header and fetches later pages during iteration, so `limit=1000` only sets the page size.

Third, the daily layout has to be rebuilt. The loop collects rows by `starting_at`, and any date absent from `by_day` had no row returned. Insert zeros for those dates, but skip recent ones, since their data might not have arrived. Rows aren't chronological in this call; the query parameters `order_by=time&order=asc` would sort them by day. The same recipe of `1d` buckets, `limit=1000` and zero-filling applies to `client.beta.organization.analytics.usage.list`, with the report's own `group_by[]` values.